Working alone on a beekeeping-records assistant, a developer has one server and no identity provider to issue signed tokens. She wonders whether she must set one up before her app can authenticate to Anthropic's authorization server.

Claude Platform OAuth (beta) gives a confidential client two options for `POST` requests to the pushed authorization request (PAR), token and revocation endpoints. The first is a client assertion, a JWT from an identity provider, sent as `client_assertion` with `client_assertion_type=urn:ietf:params:oauth:client-assertion-type:jwt-bearer`. The second is `client_secret`, which takes the place of those two parameters in the request body. She chooses the secret:

```bash
curl https://auth.claude.com/v1/oauth/token \
  -H "Content-Type: application/x-www-form-urlencoded" \
  --data-urlencode "grant_type=refresh_token" \
  --data-urlencode "refresh_token=$REFRESH_TOKEN" \
  --data-urlencode "client_id=$CLIENT_ID" \
  --data-urlencode "client_secret=$CLIENT_SECRET"
```

`client_id` goes in the body too, and it stays required if she later moves to client assertions.